In both TypeScript and C#, access to the Anthropic-run Claude API through a Google Cloud project comes from a package made for that purpose. A TypeScript project installs and constructs it like this:

```bash
npm install @anthropic-ai/google-cloud-sdk
```

```typescript
import { AnthropicGoogleCloud } from "@anthropic-ai/google-cloud-sdk";
const claude = new AnthropicGoogleCloud();
```

A C# project runs `dotnet add package Anthropic.GoogleCloud`, adds `using Anthropic.GoogleCloud;` and calls `new AnthropicGoogleCloudClient()`. Either client is in beta and talks to Claude Models on Google Cloud (Anthropic managed).